Requests to `/v1/messages` that contain `role: "system"` messages have the zero data retention (ZDR) status eligible. Such messages are called mid-conversation system messages in the Claude Messages API, and they add a system instruction at a later point in the `messages` array on supported models. The status comes with a qualifier: restrictions apply to Covered Models. Including one of these messages is therefore not, taken alone, a reason for a request to lose ZDR eligibility.